Architectural support and shared evaluation frameworks were two things Grab received from Anthropic in addition to a technology license, and the super-app valued that wider collaboration, Anthropic's case study reports. Grab Product Manager Chris Collard described Anthropic as working alongside Grab's teams on business challenges. His phrase for the company behind Claude, which powers Grab's Merchant AI Assistant, was "a true strategic collaborator in our AI journey."